**Q: What's "Cyera on Cyera"? And why would permissions matter more for agents than for people?**

"Cyera on Cyera" is Joe Tustin's name for how the security company used its own platform to settle access questions during its Claude Cowork rollout. Tustin is Cyera's Principal Technologist for Applied AI. The platform mapped who could reach which Snowflake tables, and the team re-scoped permissions where needed. Anthropic's case study notes that opening analytics to 1,500 employees put Snowflake in front of people who had never queried it. Agents add to the stakes: Cyera's research across 2.4 million workers found that employees typically access only 4% of the data they are granted, whereas agents can use whatever their permissions allow.